A platform engineer has been asked to prepare Claude Code for several hundred developers. His task board is full of controls to configure, and he cannot tell which should come first.

The AI-native SDLC (software development lifecycle) playbook on Claude Academy lists what a platform team sets up, in roughly the order of rollout:

1. Setting up Claude Code for the organization, the admin decision map and starting point
2. Settings and precedence
3. Server-managed settings
4. Permissions
5. Sandboxing
6. Hooks
7. Skills
8. Plugins and private marketplaces
9. Managed MCP
10. Enterprise deployment
11. Enterprise network configuration
12. Monitoring and the analytics dashboard
13. The Compliance API
14. The security model

He can sort his board by this list, beginning with organization setup. The sequence is approximate, not a strict dependency chain.